Intake forms at Priya's family resource center record each visitor's disabilities, medical conditions and immigration status. She'd like Claude to help her spot trends across the forms. Whether those fields can go in depends on which version of Claude her organization has. Nonprofit staff should leave health and disability details out of Claude unless their organization has the HIPAA-ready version, which is available on Enterprise plans only and not on Team. Immigration status gets the same handling as health details, so it stays out under the same condition. Priya's first step is to ask her Claude admin whether the organization has the HIPAA-ready version. If it doesn't, she leaves all three kinds of detail out of anything she enters in Claude.